Dana manages quoting at a machine shop. Last month her lead estimator spent an afternoon pricing a bracket and sent the customer five questions, then learned that the shop could not make the part at all. She wants that discovered on the first day.

The `customer-inquiry-intake` skill in Anthropic's Claude for Manufacturing plugin, published in the GitHub repository anthropics/claude-plugins-official, fixes the order of work for this reason. Its manufacturability constraint check, which tests whether the plant can build the job as specified, runs before any questions go to the customer and before the bid/no-bid call on whether to quote.

The ordering does two things. A job that cannot be built as specified is caught at intake, before somebody has spent hours pricing it. The plant also never asks a customer a list of questions about a part it physically cannot make.